Before running an unfamiliar compatibility script on his laptop, a cautious infrastructure administrator named Kwame asks whether it could create, alter, or destroy anything in his Anthropic organization. He is also about to board a long flight and wonders whether the script depends on a live service.

The script is tfcompat, the breaking-change check in `tools/tfcompat/` of the anthropics/terraform-provider-anthropic repository. It runs offline and applies nothing. Its work consists of building the Anthropic Terraform provider from the base of a change and from its head, then running Terraform's validate and plan on the same configurations under both builds. It stops at those two steps and never carries out a plan, so the check leaves Kwame's Anthropic organization and his Claude Managed Agents resources as they are.